**My deploy script sleeps ten minutes after we enable our own bucket on a Claude workspace, then continues. Good enough?**

A fixed ten-minute timer can end too early. When a new workspace, or one with no bucket, starts using customer-owned storage, the change usually takes effect within 10 minutes, but it can take longer. Customer-owned storage means that Sealed Safety Data (encrypted prompts, responses, and model reasoning) goes to a bucket in your own cloud account, which Enterprise Frontier Safeguards (EFS, in beta) requires.

Base the wait on the bucket:

1. Watch for the first new object to arrive.
2. From that moment, wait 10 more minutes.

Plan your checks and your move to production around that sequence.